**Idempotent handlers and clear errors (email-agent demo)**

Idempotency and error messages are two best practices for action handlers in the email-agent demo, part of the anthropics/claude-agent-sdk-demos repository. A handler is the async TypeScript function that executes a one-click chat action. The Actions Specification (v2) recommends designing handlers to be idempotent when possible, meaning that running the same operation again has the same effect as running it once. It also recommends error messages that are clear and actionable.